**`Anthropic(model="claude-opus-5-5")` in LlamaIndex**

`Anthropic`, imported from `llama_index.llms.anthropic`, is the LlamaIndex class that creates a Claude LLM object in Python. The Claude Cookbook RouterQueryEngine notebook (March 1, 2024) constructs it with a single argument, `model="claude-opus-5-5"`, which selects Claude Opus 5.5. The resulting object is stored in the variable `llm` and serves as the notebook's language model.

```python
from llama_index.llms.anthropic import Anthropic
llm = Anthropic(model="claude-opus-5-5")
```